An intern at a river cleanup nonprofit has to fill the organization's social feeds for the month. The best material is buried in the annual impact report that Claude helped write, and few followers will open a long document.

Claude can pull the 5-6 most compelling statistics from an impact report and turn them into shareable social media posts, each with a short caption that explains why the metric matters. The request goes in as a follow-up in the conversation that produced the report:

```
Pull out our 5-6 most compelling statistics and create social media posts. For each metric, write a short caption that explains why it matters. Make them shareable—the kind of content that helps donors understand our impact quickly.
```

Because donors will see these numbers, the intern checks each critical metric against the source records before posting.